Imagine searching for a record of a file deleted last week through the Claude Files API and finding nothing, because logging was enabled only yesterday. That gap is permanent: file operations from before the switch-on were not captured and cannot be recovered. The order matters, so enable logging first and depend on the trail second. The thing to turn on is the organization's Compliance API, whose Activity Feed holds these records.